A fitness-app team has a nightly cleanup job that strips unrecognized roles and buckets from its Google Cloud project, and its build machine runs Terraform 1.7. The team wants to host Claude safety data in that project.

Both details stand in the way of customer-owned storage on Google Cloud Storage. This feature of Enterprise Frontier Safeguards (EFS, in beta on Claude Platform) keeps a workspace's Sealed Safety Data in a bucket in your own cloud account. It needs a Google Cloud project in which no automation removes custom roles, grants, or buckets, so the team must stop the job from removing them or choose another project. Two tools are also required: Terraform 1.9 or later and the Google Cloud CLI. The team upgrades Terraform and installs the CLI before it begins setup.